**Briefing: Trade Secret and Copyright Templates in claude-for-legal**

*Status of the lists.* The element templates used by the claim-chart skill, part of the litigation-legal plugin in Anthropic's claude-for-legal repository, set out starting lists of elements for causes of action in areas that include trade secret/IP, employment, antitrust and securities law. They do not state the controlling law. Before evidence is mapped to an element list, the pattern jury instruction or governing statute of the user's jurisdiction has to be confirmed, because it controls.

*Trade secret misappropriation (DTSA / UTSA).* This template draws on 18 U.S.C. § 1836 and UTSA § 1. Its first element is that the information qualifies as a trade secret, meaning that it is not generally known and derives economic value from not being generally known. The second is that the owner took reasonable measures to maintain secrecy. The third is misappropriation, which takes the form of acquisition by improper means, or disclosure or use in breach of a duty to maintain secrecy.

*Jurisdiction warnings for trade secrets.* According to the template, the DTSA requires an interstate nexus. It also says that most states have adopted the UTSA, but that New York has not and follows the common-law Restatement of Torts § 757 approach, and that Massachusetts has not and is marked with MUTSA. Whether related common-law tort claims are preempted varies.

*Copyright infringement.* Resting on 17 U.S.C. § 501, this template lists only two elements: ownership of a valid copyright, and copying of constituent elements of the work that are original. Its caveat says that registration or preregistration is required before an infringement suit is filed, citing *Fourth Estate Public Benefit Corp. v. Wall-Street.com, LLC*, 586 U.S. 296 (2019). Substantial similarity analysis differs from circuit to circuit.